An IT administrator, Cedric Henry, uninstalled a suspicious Claude Code plugin from a developer's workstation, then searched the disk and found its files still sitting in a hidden folder. He wondered whether the uninstall had failed.

It had worked as designed. After an uninstall, a plugin's files remain under `~/.claude/plugins/cache/` for at least 14 days, until a background sweep removes them. There is one more wrinkle: once the last plugin on the machine is uninstalled, orphaned directories stay until another plugin is installed.

Cedric doesn't have to wait. He can delete the files immediately by removing the plugin's directory himself, at `~/.claude/plugins/cache/<marketplace>/<plugin>/`, substituting the marketplace and plugin names.